**We're on the Enterprise plan. I assumed MCP-delivered skills would work on the web, and that connector skills would show up in the Desktop app. Is that the case?**

No on both counts, going by Anthropic's November 24, 2026 announcement of Skills over MCP, the beta that lets MCP servers deliver skills alongside their tools. At that date the feature wasn't on the web for the Enterprise plan yet. The Desktop app doesn't support skills from connectors either. The beta does cover Claude Code v2.1.331 or later in the terminal and in the Desktop app's Code tab.